**Six query parameters for a Zoom authorization request**

Six query parameters make up an authorization request protected by both `state` and PKCE in the Zoom plugin's example: `response_type=code`, `client_id`, `redirect_uri`, `state`, `code_challenge` and `code_challenge_method=S256`. The last three carry the protections against Cross-Site Request Forgery (`state`) and authorization code interception (PKCE):

```javascript
authURL.searchParams.set('state', state); // CSRF protection
authURL.searchParams.set('code_challenge', code_challenge); // PKCE
authURL.searchParams.set('code_challenge_method', 'S256');
```

Here `authURL` points to `https://zoom.us/oauth/authorize`, and the app redirects the user there. The example comes from the OAuth skill of the partner-built Zoom plugin in Anthropic's knowledge-work-plugins GitHub repository.